**Q: Implementing `zoom` for the computer use toolset. Is `region` x, y, width, height? What do I send back?**

It's two corners. In Claude's `computer_toolset_20260801` toolset, the `zoom` member takes `region` as `[x0, y0, x1, y1]`: the top-left corner followed by the bottom-right corner of the area to inspect.

```json
{
  "type": "tool_use",
  "id": "toolu_01Kf7k2WpB4zQx6sC9dR3hTf",
  "name": "zoom",
  "toolset_name": "computer",
  "input": { "region": [100, 200, 400, 350] }
}
```

Here the area runs from (100, 200) to (400, 350). Capture only that part of the display at full resolution and return it as an image, scaled to fit within the dimensions you normally use for screenshots and with its aspect ratio preserved. That image lets Claude read small text or dense UI that a downscaled full screenshot leaves illegible.